**Handling "Connection refused" in a skill's instructions**

A Claude skill that depends on an MCP server for tool access can spell out what to do when a "Connection refused" message appears. One sample sequence first checks under Settings > Extensions that the server is running, next confirms that the API key is valid, and finally tries Settings > Extensions > [Your Service] > Reconnect. Anthropic gives these steps under a "Common Issues" heading as its illustration of the "Include error handling" practice in "The Complete Guide to Building Skills for Claude".